**Q: I'm drawing an architecture diagram for a Claude API agent and need to know which tool boxes sit on our side of the line. How do I tell?**

Ask where each tool's code executes, since that is the primary way Claude's tools differ.

On your side go the client tools, which run in your application. These include every tool you define yourself, and also `bash` and `text_editor`, whose schemas come from Anthropic.

On Anthropic's side go the server tools, which run on Anthropic's infrastructure. `web_search`, `web_fetch`, `code_execution` and `tool_search` are examples.

For the client boxes, draw a return arrow as well: your code performs the operation and sends the output back to Claude in a `tool_result` block.